`quote-build` is the pricing skill in Anthropic's Claude for Manufacturing plugin, and it shows its working. Material is costed at what the plant actually paid on a named purchase order, not at a standard cost. Labor and machine time are priced against the routing, setup is re-amortized at each quantity break, and margin sits on a line of its own. Before committing to a date, the skill checks it against real shop load. When a customer counters, it revises the existing quote in place and records what moved and why.